**What do I call the async tools option when I create a Managed Agents session from Go?**

*I'm porting a service to Go and typing `async_tools` gets me nowhere. Does the name change per language?*

It does. In Claude Managed Agents, which is in beta under the header `managed-agents-2026-04-01`, async tools are a setting you pass at session creation, and the API field is named `async_tools`. Four SDKs spell it differently:

| SDK language | Field name |
| --- | --- |
| Java | `asyncTools` |
| PHP | `asyncTools` |
| C# | `AsyncTools` |
| Go | `AsyncTools` |

For your Go port, use `AsyncTools` with both words capitalized. Java and PHP start the name with a lowercase letter, while C# matches Go.